**Editing the last `user` message instead of appending one**

Sometimes a newly arrived tool result belongs inside the `user` message that was already sent. With async tools on the Claude Messages API, that happens when Claude's answer to the message was never added to the conversation, for instance because it came back empty or `max_tokens` ended it partway through a tool call. The earlier message remains last in `messages` and receives the result. Two results for the same call can't share it, since the limit is one per call. This is the rule for a response that the application leaves out.